"Claude's application key" is a field in the connect form of the Claude Tag Datadog connector, and it takes the Application key created in Datadog. The form treats the field as optional, so the connector can be saved without it. Reading Datadog metrics, monitors, and dashboards does require the Application key, however, so fill the field in. Because this key carries the read scopes, restrict it to read-only roles in Datadog.